The Zoom Rooms Content table in the granular OAuth scopes reference of the Zoom plugin (anthropics/knowledge-work-plugins) draws on four scope resources. A resource is the third part of a scope string, between the action and the `admin` or `master` suffix. Two of them concern Digital Signage and two concern the Zoom Rooms background image library:

```
digital_signage_library_playlists
digital_signage_library_contents
background_library_content
background_library_folder
```